Access can land on the wrong GitHub repository when a pipeline pushes a saved list to a Claude Tag Bundle. Picture `acme/api` being renamed and another repository then being given the name `acme/api`; the saved entry can now grant Claude access to that second repository. To avoid this with the Claude Tag API (beta, Claude Enterprise organizations only), read the Bundle's repositories again and update the names in your stored list before you send the update.